**Case study: a report on 25 cost codes**

A platform team tags its projects with the key `cost_code` and wants two weeks of daily cost for 25 of the codes. It uses the cost endpoint of the Usage and Cost Analytics API, where project tag reporting is in beta (header `analytics-usage-cost-2026-08-24`).

The first attempt listed all 25 values as filters on the one key. The logic was sound, since several values for the same key match with OR, while different keys combine with AND. The request still returned a `400` error, because one request can filter by no more than 20 tag values in total.

The team replaced the filters with a single group-by entry:

```
group_by[]=tags.claude_project[cost_code]
```

This form begins with `tags.`, whereas the filters began with `tags[`. It returns one row for each value of the tag, and the team's script keeps the rows for its 25 codes. A side effect is that none of the code values appear in the URL or request logs any longer, although the key `cost_code` still does.

Grouping brought the grouping limits into play, so the team checked them. With `time_bucket_width` at `1d` (or not set) and no other dimension, the range can be 31 days and `group_by[]` can hold up to 5 project tags. Two weeks and one tag fit. Adding a dimension such as `model` would have cut the range to 3 days. Because the request sets `time_bucket_width`, it also sends `ending_at`.

One bug remained. The key was stored as `Cost_Code`. The request worked, since keys are case-insensitive in requests, but rows show the stored spelling and the script's lookup found nothing. An Enterprise Admin API key with the `read:project_tags` scope listed the stored keys, and the script now reads `Cost_Code`.